**Design note: one Java service, several Claude providers**

**Goal.** Our service uses the Anthropic Java SDK (anthropic-sdk-java) and must reach Claude through Amazon Bedrock, Vertex and Microsoft Foundry, with endpoints that differ between deployments. This note records which SDK release supplied each capability so that we can set a version floor.

**Endpoint control.** Version 1.3.0 (2025-04-30) added support for setting the base URL, the root address that requests are sent to, through an environment variable. That release also made pagination robust to missing data. Version 2.2.0 (2025-07-18) went further with per-endpoint base URL support and a `withOptions` method on the client.

**Vertex.** The global region endpoint became available in 2.2.0. The same release added Search Result Content Blocks on the API side.

**Bedrock.** We plan to authorize with API keys, which the client has supported since 2.7.0 (2025-09-10). That version also brought the `web_fetch_20250910` tool and Documents in tool results.

**Microsoft Foundry.** Client support for Anthropic models on Microsoft Foundry arrived in 2.12.0 (2026-01-29), the latest of our requirements.

**Decision.** The floor is 2.12.0. Three further client changes come with it:

- The dispatcher executor service became configurable.
- The `HttpRequest#url()` method was added.
- The client began sending the `X-Stainless-Kotlin-Version` header, so tests that compare outgoing headers exactly should expect it.

**Rejected option.** Pinning 2.7.0 would cover the Bedrock API keys and the Vertex global endpoint, but it predates Microsoft Foundry support.